# Questions about review jobs that skip session resume

The Claude Cookbook's scheduled repository reviewer (Python Claude Agent SDK) resumes its previous session on each run. Resuming is one design choice among three, and some jobs fit a fresh session better.

**Should a CI reviewer that gates pull requests resume?**
No. Each pull request is judged on its own, so use a fresh session per invocation. Nothing from earlier runs, whether opinions or context, should influence the present verdict.

**My TODO-debt tracker compares against last week. Doesn't that require a resumed session?**
It requires only what last week's run reported. Start a fresh session and feed the prior findings in. Their ids are enough to say which items are still open, every cycle looks at the code afresh, and the job has no saved session that can turn stale or disappear.

**What should an unattended review print, whichever session style it uses?**
A program reads the result, so the output should be exit codes and fixed, greppable lines. The recipe's script, `scheduled_review.py`, prints a `VERDICT` line for the repository, prints `REVIEW-RUN-COMPLETE` only when the run succeeded, and exits non-zero on every failure.

**I tried the resuming script and no longer need it. What is left on disk?**
Two things remain. The script's service directory holds `.last_review_session`, which you delete directly:

```bash
rm /srv/reviewer/.last_review_session
```

The runs also left session transcripts under `~/.claude/projects/`, or under the `projects/` directory in `CLAUDE_CONFIG_DIR` if you set that variable. Deleting the matching project folder there removes them.